A puzzle newsletter is assembled by a Ruby script that asks Claude for famous numbers. The prompt pleads for "JSON only", and the script then parses the text and copies each value into its own objects by hand.

Structured outputs replace both steps. In the Anthropic Ruby SDK, the developer defines the response shape as an `Anthropic::BaseModel` class and passes that class as `format` inside `output_config`. This request uses Claude Opus 5.6:

```ruby
class FamousNumber < Anthropic::BaseModel
  required :value, Float
end

class Output < Anthropic::BaseModel
  required :numbers, Anthropic::ArrayOf[FamousNumber], min_items: 3, max_items: 5
end

message = client.messages.create(
  model: Anthropic::Model::CLAUDE_OPUS_5_6,
  max_tokens: 1024,
  messages: [{ role: "user", content: "give me some famous numbers" }],
  output_config: { format: Output }
)

message.parsed_output
```

Calling `message.parsed_output` returns an instance of `Output`, whose `numbers` field holds `FamousNumber` objects. The script can work with those directly and drop its manual parsing code.